**Which environment variables does the Skills Cookbook need?**

Just one is required. The guide `skills/CLAUDE.md` in anthropics/claude-cookbooks says the `.env` file must contain your API key:

```bash
ANTHROPIC_API_KEY=your-api-key-here
```

A second variable, `ANTHROPIC_BASE_URL`, is optional. The guide lists it for advanced examples, to be set if you are using a proxy:

```bash
ANTHROPIC_BASE_URL=https://api.anthropic.com  # If using proxy
```

To create the file during setup, run `cp .env.example .env`, then edit `.env` and add your `ANTHROPIC_API_KEY`.